A beekeeping forum's Go bot should let Claude check current information online before answering. Its author keeps a small file of string constants for tool names and types, expecting to fill both in by hand.

That file is unnecessary for web search. The Anthropic Go SDK gives each Anthropic-defined tool a version-suffixed struct ending in `Param`, and its `Name` and `Type` fields are `constant.*` types. Their zero value marshals correctly, so an empty literal is a complete declaration:

```go
Tools: []anthropic.ToolUnionParam{
    {OfWebSearchTool20260318: &anthropic.WebSearchTool20260318Param{}},
},
```

Bash, text editor and code execution are declared in the same empty form. One group differs: `ToolSearchToolRegex20251119Param` and `ToolSearchToolBm25_20251119Param` have a string-enum `Type`, which the developer must set if the bot ever adds tool search.